**Q: Negotiating positions differ depending on which side of a data processing agreement you sit on. How does the privacy-legal plugin in claude-for-legal organize that?**

The DPA (data processing agreement) playbook in the plugin's practice profile template is split by role into two tables. Customer DPAs, where the company is the processor, use the columns "Our standard", "Fallback" and "Never". Vendor DPAs, where the company is the controller, use "We require", "Acceptable" and "Never accept".

Two more items sit in the playbook. "The one thing" records the DPA term that is an automatic no. A note under the processor table records any deltas between the team's DPA template, which the cold-start interview reads as a seed document, and the positions that the team stated.